**Q: Where are groups in the Admin API for Claude Enterprise? I need to create one, rename another, and see what roles each has.**

The resource is named `rbac_groups`, and it has five endpoints:

```
GET    /v1/organizations/rbac_groups
POST   /v1/organizations/rbac_groups
GET    /v1/organizations/rbac_groups/{rbac_group_id}
POST   /v1/organizations/rbac_groups/{rbac_group_id}
DELETE /v1/organizations/rbac_groups/{rbac_group_id}
```

On the collection path, `GET` lists your enterprise's groups and `POST` creates one. On the path with an ID, `GET` reads the group, `POST` renames it and `DELETE` deletes it. Reading groups also shows the custom roles attached to each, although those attachments are changed in claude.ai organization settings, not through the API.

These endpoints exist only for Claude Enterprise (claude.ai). Reads need an Enterprise Admin API key with `read:rbac_groups`, and writes need `write:rbac_groups`.